"Be clear and direct" asks prompt writers to give explicit instructions, because current Claude models, including Claude 4.6 and later models and Claude Haiku 4.5, respond well to them. Anthropic's principle has two concrete practices. One is to be specific about the output format and the constraints you want. The other is to write instructions as sequential steps, in a numbered list or bullet points, whenever the order of the steps or their completeness matters.